Claude in Chrome is an Anthropic product that puts Claude inside a web browser. Its purpose is to let Claude work alongside any page, so the assistance happens in the browser next to the web content a person has open. The Claude Help Center keeps a dedicated collection of five articles for the product: Get started with Claude in Chrome, Claude in Chrome permissions guide, Use Claude in Chrome safely, Claude in Chrome admin controls, and Claude in Chrome troubleshooting.